An open-source maintainer makes his own extra checkouts with `git worktree add`. He changed into the `src` subfolder of one, resumed an interrupted Claude Code session that had been isolated in that checkout, and Claude Code declined to re-enter it.

The launch location caused the refusal. A worktree is a separate working directory of a repository, and Claude Code re-enters the ones it created with git under `.claude/worktrees/` even when launched from inside them. From inside any other worktree, it re-enters only if it can vouch for the worktree from there. It declines for a worktree that is its own repository, for one without git metadata, and for a launch from a subdirectory of a worktree made with `git worktree add`. For those cases, run the resume from the main checkout:

```bash
claude --resume <session-id>
```